# The `messages` parameter in a Message Batch request

`messages` is the required array of input messages in the `params` of a Claude Message Batch request. It holds the prior conversational turns, each an object with a `role` and `content`, and the model generates the next Message. A single request can contain up to 100,000 messages. Claude models are trained on alternating `user` and `assistant` turns, and consecutive turns with the same role are combined into one.

```json
[{"role": "user", "content": "Hello, Claude"}]
```